**Where Claude Code applies local settings immediately**

In most untrusted folders, Claude Code holds the rules in `.claude/settings.local.json` until it can check the file with git. It skips both the wait and the git check when launched in your home directory, or in a directory whose `.claude` subdirectory is your `CLAUDE_CONFIG_DIR`. The shortcut is lost if the `CLAUDE_CONFIG_DIR` directory lies within a git repository and your local settings are kept at that repository's root. The name for this special location is the configuration home.